**Plans for Claude for Financial Advisors**

The Claude for Financial Advisors plugin works on paid Claude plans. For Registered Investment Advisors (RIAs), however, Anthropic recommends one plan in particular, Enterprise. The stated reason is that Enterprise is the only plan that includes audit logs and compliance controls for a regulated firm. The recommendation is not a requirement for running the plugin, which is available on paid plans more broadly.